**Compatibility sheet: where Anthropic SDK middleware is available**

Before building on middleware, confirm three things: that the need fits the feature, that the platform supports it, and that the model is on the supported list. Middleware is the Anthropic SDK hook that runs your code before the HTTP client sends a request and after it receives the response.

**Does the need fit?** The hook is meant for cross-cutting concerns, that is, behavior shared by many requests. Typical ones are request annotation, logging, a fallback model for requests that are declined, and custom retries.

**Is the platform covered?**

| Platform | Status |
|---|---|
| Claude API | stable |
| Amazon Bedrock | stable |
| Amazon Bedrock (bedrock-runtime) | stable |
| Claude Platform on AWS | stable |
| Claude Models on Google Cloud (Anthropic managed) | stable |
| Claude Models on Google Cloud (Google managed) | stable |
| Microsoft Foundry | stable |

**Is the model supported?**

| Family | Model IDs |
|---|---|
| Fable | `claude-fable-5-2`, `claude-fable-5-1`, `claude-fable-5` |
| Mythos | `claude-mythos-5-2`, `claude-mythos-5-1`, `claude-mythos-5`, `claude-mythos-preview` |
| Opus | `claude-opus-5-6`, `claude-opus-5-5`, `claude-opus-5`, `claude-opus-4-8`, `claude-opus-4-7`, `claude-opus-4-6`, `claude-opus-4-5-20251101` |
| Sonnet | `claude-sonnet-5-6`, `claude-sonnet-5-5`, `claude-sonnet-5`, `claude-sonnet-4-6` |
| Haiku | `claude-haiku-5-5`, `claude-haiku-4-5-20251001` |

The table holds twenty model IDs: three Fable, four Mythos, seven Opus, four Sonnet and two Haiku. Two of them carry a date suffix, `claude-opus-4-5-20251101` and `claude-haiku-4-5-20251001`. One, `claude-mythos-preview`, has no version number in its ID.

As an example, a team that wants to annotate its requests to `claude-sonnet-5-6` on the Claude API passes all three checks: annotation is an intended use, middleware is stable on that platform, and the model is listed.